**Decision guide: continue, ask again or stop in the TRES feedback flow**

In the TRES Finance plugin for Claude Code, the skill `tres-request-skill-update` gathers feedback and saves it with the TRES MCP tool `save_ai_conversation_feedback`. It gives Claude a rule for each point at which the flow can branch.

**Did `get_viewer` fail?** This TRES MCP tool identifies the submitter's organization. If the call fails, Claude continues with "Unknown org" as the submitter.

**Is the description empty?** Claude asks again, because a description is required.

**Has the user seen what will be sent?** Step 4 calls for a preview made up of the Headline (max 80 characters), Category, Area (a skill name, "MCP" or "General"), Org, a structured description of context, substance, supporting details and impact, and Tags as a comma-separated list. The conversation excerpt due for submission is shown too, so that the user has informed visibility into what leaves their machine.

**How did the user respond to the preview?**
- If they want edits, Claude iterates on the draft.
- If they explicitly confirm, Claude submits. Nothing short of explicit confirmation allows it to proceed.
- If they cancel, Claude says "No problem — feedback was not submitted" and stops.

**Did the submission succeed?**
- If it did, the message is "Your feedback has been submitted — thank you! The team will review it." When the feedback was a bug or blocker, Claude also advises reaching out to the team directly if the matter is urgent.
- If `save_ai_conversation_feedback` failed, Claude surfaces the tool's error and makes two suggestions: check that the TRES API token is valid, and try again, since the problem may be transient.